A product engineer at a travel site sees one request to Claude take far longer than the rest. Her own timer wraps the whole call, so it can't say whether the model, a web search or an MCP server was responsible.

The Claude API's OpenTelemetry span for a Messages request, `anthropic.messages.create` with kind `SERVER`, has children that break down the work. They are `anthropic.model_request` spans; a tool span for each use of a server tool or an MCP connector tool that the API runs in the request; MCP client spans, except those for tool calls; and an `anthropic.compaction` span for each compaction. She should expand the API span in her trace viewer and read these children. The Anthropic SDK's span of the same name has only the API span as its direct child.